**I assumed Agent Skills arrived with the 5-series and that our Opus 4.x deployment is locked out. True?**

No, six 4-series models support Agent Skills, the filesystem-based modules that package instructions, metadata and optional resources for Claude. Four of them are Opus models:

- `claude-opus-4-8`
- `claude-opus-4-7`
- `claude-opus-4-6`
- `claude-opus-4-5-20251101`

The remaining two are `claude-sonnet-4-6` and `claude-haiku-4-5-20251001`. Compare your deployment's exact model ID against these. Note that two of the IDs carry a date suffix, `20251101` for Opus 4.5 and `20251001` for Haiku 4.5, while the other four have none. If your Opus model is one of the four above, it can use Agent Skills without a move to the 5-series.